**Which tools the Mintlify connector gives Claude**

Before his team links its documentation to Claude, an engineering manager named Dele wants an exact inventory of the actions on offer. He asks how many there are and what each is called, so that he can share the list with his writers.

The Mintlify connector in the Claude marketplace, which lets Claude search, read and edit Mintlify documentation, provides 15 tools. A tool here is a named action that the connector makes available to Claude. The listing names them in this order:

1. `checkout`
2. `save`
3. `discard_session`
4. `read`
5. `search`
6. `list_nodes`
7. `get_session_state`
8. `diff`
9. `edit_page`
10. `write_page`
11. `create_node`
12. `update_node`
13. `move_node`
14. `delete_node`
15. `update_config`

Dele notes that the connector is not read-only: Mintlify's listing says Claude can edit content directly and ship changes.